**What counts as a network path in Claude Code**

Network paths, which Claude Code refuses as working directories since v2.1.257, include these kinds:

* UNC shares such as `\\server\share`
* Local paths that lead to a network location through a symbolic link or junction
* Automount paths such as `/net/<host>`, unless you launched Claude Code from a directory under that host's automount; reads under that automount still go through the network path check

Two kinds fall outside the definition: mapped drive letters and `\\wsl$` paths.